A tool that summarizes whole novels for a publisher began failing on long manuscripts in May 2026. It runs on Claude Sonnet 4.5, still sends the beta header `context-1m-2025-08-07`, and handles short books without trouble.

The cause is a retirement. On April 30, 2026, the 1M token context window beta ended for Claude Sonnet 4.5 and Claude Sonnet 4. The header now does nothing on those two models, and any request larger than their standard 200k-token context window returns an error. That explains why only the longest manuscripts break.

To get the 1M window back, the developer migrates to Claude Sonnet 4.6 or Claude Opus 4.6. Both models include the 1M token context window at standard pricing and require no beta header, so `context-1m-2025-08-07` can come out of the request code.